**Q: I'm new to telecom, so maybe this is naive. T-Mobile's T-Mix lets people personalize their plans. Couldn't the company have done that just by changing what's included in a plan?**

A: It took much more than that, according to Anthropic's December 17, 2026 article on T-Mobile's use of Claude. Thousands of interconnected systems sit behind every T-Mobile customer interaction, ranging from commerce and orders to partner integrations and provisioning. To build T-Mix, teams had to rethink three things: how plans and benefits are configured, how orders are processed, and how different systems work together across digital channels and stores. The article noted that making those systems cooperate is especially complex when a new experience changes how customers shop for and manage wireless service.